**Shipping an internal bundle without manual uploads**

Priya, a platform engineer, keeps her company's code-review instructions in a folder and wants her release pipeline to publish them for the whole organization. The Claude Plugins API has an endpoint for this, Create Plugin:

```
POST /v1/organizations/plugins
```

One call creates an organization-owned Plugin and its first version together. The request body is `multipart/form-data` with three parameters. `files[]` carries the version's files, which must include the manifest `.claude-plugin/plugin.json`. The optional `marketplace_id` picks the plugin marketplace that receives the Plugin, and the optional `release_notes` holds text stored with the version.

Priya's pipeline authenticates with an Admin API key that has the `write:plugins` scope. The Plugins API serves Claude Enterprise organizations only, and it excludes Claude Platform (Claude Console) organizations and organizations with HIPAA readiness enabled.